**"Dispatch turns" in our Claude analytics export: what's that? Can I compare it against Chat?**

Dispatch turns measure autonomous background work. They are one of the per-user daily activity metrics in the Claude Enterprise Analytics API, which is available on the Enterprise plan only and aggregates usage per day. The metric is exclusive to Claude Cowork, so there's no Chat or Claude Code counterpart to set it against. It sits beside the other Cowork per-user figures: distinct sessions started, tool actions completed, messages sent, skill invocations, and connector invocations. For a cross-product comparison, use the org-wide DAU, WAU, and MAU counts, which cover Claude Cowork alongside Chat and Claude Code.